**Q: single-agent-loop-kit: which commands for outdated prompt instructions and for cutting spend?**

For outdated instructions, `/claude-api prompt-audit`, and for spend, `/claude-api cost-optimize`. Both are existing Claude Code commands that the single agent loop kit (GitHub repository anthropics/single-agent-loop-kit) hands off to instead of rebuilding. The prompt audit belongs to step 5, the upkeep step, which shrinks the prompt, prunes skills and settles ownership. There the command finds instructions that were written for older models. The kit places `/claude-api cost-optimize` after the design work: it is for trimming spend once the design has settled.